**A 503 that should not be retried**

Devendra maintains an onboarding job that sets up a Workspace for each new team through the Claude API, using `POST /v1/organizations/workspaces`. His job resends any request that fails with a server error. One morning it receives HTTP 503 with the code `workspace_created_incomplete`, and he wonders whether resending is safe.

For this error, the create should not be sent again. The Workspace was already created, but some of what the request asked for did not take effect, or may not have. The details, of type `WorkspaceCreatedIncompleteErrorDetails`, identify it:

```
error_code: "workspace_created_incomplete"
workspace_id: string
```

`workspace_id` is the ID of the Workspace the request created, and the error's `message` says what to do with that Workspace. Devendra exempts this code from his retry logic, records `workspace_id`, and follows the `message`.